HSR filings, CFIUS, foreign-investment review and approvals specific to a sector can all surface while a deal's data room is being read for issues. Because each implies a step to take before closing, they are sent on to the `closing-checklist` skill as regulatory filings and approvals. The skill that flags them during extraction and makes the handoff is `diligence-issue-extraction`, in Anthropic's claude-for-legal corporate-legal plugin.